The project plan for a bike-shop support chat includes a two-week item labeled "teach the model to act like an assistant." Its author assumes that any language model merely continues text until someone trains it to answer customers.

That assumption fits a pretrained model, which learns to predict the next word and is not inherently good at answering questions or following instructions. Claude has already gone further. Anthropic trained Claude with reinforcement learning from human feedback (RLHF) to make it a more helpful assistant. RLHF is a training technique that brings a pretrained language model's behavior in line with what people prefer, which can include following instructions better or behaving more like a chatbot.

The bike shop's developer can drop the item and work on prompts. The Claude API does not currently offer fine-tuning (further training on additional data); interested teams can ask their Anthropic contact.